A request for a business card, flyer, poster, social post or slide deck that does not exist yet starts from a prompt rather than from an earlier design. The same holds for a new video, whether a reel, an animated post or a clip with voiceover or music. The CoDesign plugin in the Claude marketplace assigns these new-design requests to its create skill.